**Getting Anthropic Sans or a monospace face in an MCP App**

Text set in Anthropic Sans, with `sans-serif` listed after it, and monospaced text set in `ui-monospace` followed by `monospace` are both available to MCP Apps, the interactive interfaces shown in Claude conversations. The host client provides each family through a style variable, which is a CSS custom property. The value `"ui-monospace, monospace"` comes from `font-mono`, while `"Anthropic Sans, sans-serif"` comes from `font-sans`.

```css
.card {
  font-family: var(--font-mono);
}
```